**Our org manages a connector for a service, and a Claude Code plugin I installed ships an MCP server for the same thing. I assumed I'd get two connections, but the plugin's server isn't running. Why?**

That is intended behavior. Claude Code 2.1.83 (March 25, 2026) changed how such duplicates were handled: a plugin MCP server that duplicates an org-managed connector was suppressed instead of running a second connection. The plugin's copy is the one held back, so a missing plugin server in this situation does not mean the install failed. The rule applied to plugin MCP servers that duplicate a connector your organization manages.